**Briefing: deploying a Zoom Meeting SDK app in a Windows container**

Teams packaging a Windows Zoom Meeting SDK app for Docker have an image to build, a host to choose and an authorization rule to meet. All three are covered in the Windows reference that ships with the Zoom plugin for Claude, found under `partner-built/zoom-plugin` in the `anthropics/knowledge-work-plugins` repository.

**Image.** The template Dockerfile starts from Windows Server Core, installs the Visual C++ Redistributable, and places the SDK folder, the Release executable and `config.json` in `C:\app`:

```dockerfile
# Use Windows Server Core
FROM mcr.microsoft.com/windows/servercore:ltsc2022

# Install Visual C++ Redistributables
ADD https://aka.ms/vs/17/release/vc_redist.x64.exe C:\vcredist.exe
RUN C:\vcredist.exe /install /quiet /norestart

# Copy your application
WORKDIR C:\app
COPY SDK C:\app\SDK
COPY x64\Release\YourApp.exe C:\app\
COPY config.json C:\app\

CMD ["C:\\app\\YourApp.exe"]
```

**Host.** Windows containers need a Windows-based Docker host. The reference adds that GUI applications are supported in these containers but will not display their UI.

**Authorization.** A notice marked important states: "Beginning **March 2, 2026**, apps joining meetings outside their account must be authorized." Three options are listed for meeting that requirement:

| Option | Field | Note in the reference |
|---|---|---|
| App Privilege Token (OBF) | `app_privilege_token` | Recommended for bots |
| ZAK Token | `userZAK` | Zoom Access Key |
| On Behalf Token | `onBehalfToken` | For specific use cases |

A containerized bot that joins meetings outside its own account therefore falls under the March 2, 2026 rule, and the App Privilege Token is the option recommended for it.